"Total access sets: 12" reads the summary that a developer at a weather app company posts each Monday, and colleagues take it as everything Claude can be granted in Slack. The number is simply the count of items that one list call returns.

That call is List Bundles in the Claude Tag API (beta, open to Claude Enterprise organizations only). A Claude Tag Bundle is a named set of access such as connectors and repositories. The API leaves out Bundles that Claude Tag manages itself, for example one that it creates for a channel. Reading every page of the list is still necessary, but it won't bring those Bundles in, so an audit that lists Bundles and then their targets doesn't see them.

The developer keeps the call, renames the figure "Bundles listed by the API", and adds a line stating that Bundles managed by Claude Tag are excluded.